A travel-planning assistant evaluates saved multi-turn conversations in bulk. To resend the declined ones elsewhere, its developer wrote a helper that strips every thinking block from the history, swaps the model name, and copies all other parameters untouched.

The helper puts its effort in the wrong place. Claude Message Batches have no server-side fallback, so a request that returns `succeeded` with stop reason `refusal` is retried by the developer's own code on a second model. In that retry, thinking blocks, the reasoning content from earlier assistant turns, can stay in the conversation history, so the stripping step is unnecessary. The request's settings are what need review, because they must fit the second model.

She can drop the stripping code and add a check of the request's fields against the target model, for example `claude-opus-4-8`, before the retries are submitted.